**Q: Can a quote be priced from a routing that's for the wrong revision? What about one with no revision listed?**

Anthropic's Claude for Manufacturing plugin treats the two cases differently. A routing is the operation list for one revision of a part. When its revision differs from the one being quoted or current, the data-consolidate skill leaves it on the `routings` tab marked `revision_mismatch`, and the `quote-build` skill shows it as superseded and never prices from it. A routing with no revision at all is not a mismatch, but it is not a match either. It is reported as revision-unknown and never assumed current, and `quote-build` may use it only with that label on every line it touches.